A developer changes a default value in a hand-written function of Anthropic's Rust client library and makes it reject an input that it used to accept. The automated compatibility check passes, and he assumes that nothing needs mentioning.

The CLAUDE.md of anthropics/anthropic-sdk-rust says otherwise. In this repository, `detect-breaking-changes` works by compiling a use of every public item of the base, hand-written ones too. That method misses what a function does. The file names two such gaps: changed defaults and newly rejected inputs.

Both of his edits fall into exactly those gaps, so a passing result tells him nothing about them. The instruction for contributors is "Call those out yourself," which means he has to point out the new default and the newly rejected input on his own.